Paying again for an identical system prompt and tools on each Claude API request is a cost to remove in stages. The automatic mode comes first, but it amortizes the prefix only within one conversation. A static prefix shared across many separate conversations, or built from layers that change at different rates, warrants an explicit breakpoint, written as `"cache_control": {"type": "ephemeral"}`. Gaps of over five minutes between calls call for the 1-hour TTL. Changing content must move below the breakpoint, into the latest user turn. The feature doing all of this is prompt caching.